Four months separate the two reliable knowledge cutoffs (the point through which knowledge is most extensive and reliable) found among Claude Fable 5.1 and the current Claude lineup. June 2026 covers both Fable models, 5.1 and 5.2, along with Claude Haiku 5.5, and October 2026 covers Claude Sonnet 5.6 and Claude Opus 5.6. All five use adaptive thinking, where the model chooses how much to think. Four are specified as "Adaptive (always on)", and the one specified simply as "Adaptive" is Claude Haiku 5.5.